**Context schema (Claude Cookbook content moderation pipeline)**

The context schema in the Claude Cookbook guide "Content policy enforcement with Claude" (published August 13, 2026) lists facts about an ad's placement that the platform already knows. Calling code passes them in when it asks for a verdict, and Claude extracts nothing for them. In the fictional ad-creative example, `data/ad_creatives/context.json` defines four: `country` is a string, `state` is a string or null, `channel` is display, social, video or email, and `advertiser_tier` is managed or self_serve.

```python
import json
import pathlib

DATA = pathlib.Path("data")
context_schema = json.loads((DATA / "ad_creatives" / "context.json").read_text())
```